Claude Design offers three starting points. The first is any conversation on the web or in the desktop app, where a person asks Claude for a prototype, a mockup or a set of screens. The second is the sidebar: open Artifacts, choose Design under "Make something new", and describe the design in the conversation that opens. The third is Claude Code, run inside a repository, where the request is made the same way and Claude can also read the product's code.